Mei had already raised `CLAUDE_CODE_MAX_OUTPUT_TOKENS` so Claude Code could generate a very large test fixture, yet the reply was still cut short:

```text
API Error: Claude's response exceeded the 64000 output token maximum for a request sent without streaming. The CLAUDE_CODE_MAX_OUTPUT_TOKENS environment variable cannot raise this limit.
```

The phrase about streaming identifies the cause. A streaming request failed, and Claude Code re-sent it without streaming, which limits the reply to 64,000 output tokens. Her variable cannot lift that limit. In an interactive session she can reply `continue` to ask for the rest, since text Claude already wrote stays in the conversation, or she can request the fixture in smaller pieces.

Older installs hid this problem. Before v2.1.299, a reply cut off on such a re-sent request ended the turn without the message, as if the reply were complete.